The Message Batches API is the Claude API option for work that doesn't need an immediate response, and it costs 50 percent less. For a Claude Console organization running on the monthly API credits included with a Claude Max, Ultra, or Team plan, routing such work through batches uses fewer of those credits. It suits jobs where nobody is waiting on the result, such as summarizing a backlog of documents.